Late in a Claude rollout, admins stop focusing on WAU (weekly active users) and sessions and report quarterly on outcomes such as time saved and use-case ROI. Regular cadences take over: champions are checked in with monthly and governance is reviewed quarterly. An AI Enablement CoE takes ownership of the skill library, and workshops extend to the departments not yet covered. Champions archive stale skills, merge duplicates and promote winners to plugins every quarter, bring in replacements as people rotate, and add plugins and skills enablement to new-hire onboarding. All of this makes up Phase 3, Scale and Monitor.